**Claude Code announced an update, but the upgrade failed**

You see an update notice in Claude Code, run your package manager's upgrade, and it fails. The release may not have reached that package manager yet, so the advice is to let some time pass and retry. This gap between notification and availability is a known issue for Claude Code installed through apt, dnf, apk, Homebrew, or WinGet.